**Productised "brain" tools**

Among the tools that the Productised plugin lists in the Claude marketplace, four share the word "brain" in their names. They are `add_brain_memory`, `add_brain_source`, `brain_ask` and `delete_brain_item`. Productised also lists a tool called `add_mcp_connection`, which appears in the same tool list but does not carry the "brain" label in its name.